The Perspective AI connector for Claude has seven tools that fall outside its `perspective_`, `automation_` and `conversations_` name groups:

```
agent_template_get
agent_template_search
campaign_get
integration_manage
onboarding_start
participant_invite
participant_search
```

Two of these begin with `participant_` and two with `agent_template_`. The other three each have a prefix of their own. Perspective AI is a service for AI-moderated customer interviews.